Before approving a trial of AI monitoring on her excavators, a contractor's finance director asks for one number showing whether such a system has made sites safer. Anthropic's case study of Presien, a company that runs computer vision on heavy machinery in construction and mining, gives one: critical safety events dropped by over 70% within the first three months. The figure covers early deployments of /loop, Presien's Claude-powered platform that reasons over live worksite data. The case study also describes what changed for staff. Freed from hours of daily video review, safety managers and site supervisors spent their time onsite with their teams, having the conversations that change behavior instead of watching clips at a desk.